An operations dashboard for a translation bureau displays what a Claude API listing returns, and staff notice that entries they know exist are missing. No error appears in the logs. The Rust code simply awaits the `list()` call and renders the result.

In the Anthropic Rust SDK (the beta `anthropic` crate), awaiting a `list()` call yields a single page, a portion of the full set. Whatever lies on later pages is never requested.

To have the SDK fetch every page, put `.auto_pager()` where the `.await` was, keep what it returns in a mutable variable, and loop on `try_next().await?`:

```rust
// pager is the value returned by calling .auto_pager() on the list() call
while let Some(item) = pager.try_next().await? {
    // add item to the dashboard
}
```

Plain `.await` remains the right choice when one page is all that a screen has to show.